Amara's first draft for an inventory agent puts the MongoDB Atlas connection string in a file the agent can open. She dislikes that and wonders which other wiring is available.

The Claude Cookbook guide to MongoDB Atlas with Claude Managed Agents (June 22, 2026) describes three ways to wire the data path. Its stated goal is that the MongoDB credential never enters the agent context, a cloud sandbox's environment, or a file the agent can read.

Path A, a host-side custom tool, is the recommended one: the lightest pattern, with the credential fully host-side because Amara's own process runs each query. Path B puts `pymongo` inside the sandbox and suits only self-hosted sandboxes, since on a cloud sandbox the connection string would land in session history. Path C registers a self-hosted MongoDB MCP server as an `mcp_toolset`, giving the broadest query surface at the cost of running a server.